**C#: how do I give the Claude Bedrock client a bearer token?**

*My .NET app has a token for Amazon Bedrock and no AWS access keys. What do I pass to the constructor?*

Pass an `AnthropicBedrockApiTokenCredentials` object to `AnthropicBedrockClient`. That object holds both the token, in `BearerToken`, and the AWS region, in `Region`. Add the `Anthropic.Bedrock` namespace from the Anthropic C# SDK, and the client can call Claude on the `bedrock-runtime` endpoint:

```csharp
using Anthropic.Bedrock;
using Anthropic.Models.Messages;

var client = new AnthropicBedrockClient(
    new AnthropicBedrockApiTokenCredentials
    {
        BearerToken = "your-bearer-token",
        Region = "us-west-2",
    }
);

var response = await client.Messages.Create(new MessageCreateParams
{
    Model = "us.anthropic.claude-opus-4-6-v1",
    MaxTokens = 1024,
    Messages = [new() { Role = Role.User, Content = "Hello!" }],
});
```

Because this model is numbered 4.6, pin the last major SDK version before API version `2026-10-21`, which such models don't support on Bedrock.